**Public client flows must be allowed**

An agency that sets up the Microsoft 365 connector in Claude for Government registers an application in Microsoft Entra ID, and that registration has a Yes/No setting named **Allow public client flows**. The correct value is **Yes**. If it is left at **No**, a member signing in to the connector from Claude Desktop is stopped with Entra error `AADSTS7000218`, and switching the value to **Yes** on the app registration clears it.